**My test customer approved our app for Linked billing. Where can I see that the link actually exists?**

The Claude Console shows it in two places. Linked billing, in beta for Claude Platform OAuth apps, connects a customer's Claude organization to one of your user profiles, so your User profiles page marks that customer's profile as **Linked**. That status is visible only to members with the Admin role, so a teammate with another role won't see it. The second place is your app's **Overview** tab, where the customer appears under **Linked customers** along with the connection ID. It should be the same `connection_id` that your back end stored when it exchanged the authorization code.